**Supported model IDs for the prefix check**

Prefix checks are stable on Claude Platform. They verify that the content preceding a returned thinking block hasn't changed, and nine models support them:

```
claude-fable-5-2
claude-mythos-5-2
claude-fable-5-1
claude-mythos-5-1
claude-opus-5-6
claude-opus-5-5
claude-sonnet-5-6
claude-sonnet-5-5
claude-haiku-5-5
```

The Fable, Mythos, Opus, and Sonnet families each contribute two versions, and Haiku contributes one. These are the models with preserved thinking, so a request that sends thinking blocks back to one of them is subject to the check.